Employees at a fleet-maintenance software company use Claude for internal tooling under the organization they set up on day one. Now the product is about to serve paying fleets, and the quickest route is to reuse that organization.

Because the company will offer Enterprise Frontier Safeguards (EFS) to those fleets, its end customers, that route is closed. All end customers are served from an external organization, kept separate from the organization used internally.

One external organization is enough. The product has a promptable offering and a non-promptable offering, and the two can share it. The layout is the existing organization for staff and an external one for all end-customer traffic.

On Claude Models on Google Cloud (Google managed), a separate project takes the external organization's place, and on Amazon Bedrock a separate account does.